**Asking Claude to fix an error, warning or failed test in VS Code**

An editor error, a warning or a failing test in VS Code can be handed to Claude Code through an entry labeled **Fix with Claude Code**. Choosing that entry writes a fix request into the extension's prompt box. The entry is shown by default on v2.1.331 and later of the Claude Code VS Code extension. To hide it or bring it back, use the setting `claudeCode.showFixActions`.